**Q: New to SingleStore here. If I want to hook my app or ORM up to it, which part of the Claude Code plugin helps?**

Look to `singlestore-integrations`, one of three skills in SingleStore's official plugin for Claude Code. A skill is guidance meant for a particular kind of request. This one is meant for when a user wants to connect an app, driver, ORM (object-relational mapper, a library that maps code objects to database tables), framework or tool to SingleStore. It is also meant for when a user asks how a specific connector works, so a question about one connector's behavior falls under the same skill.